The operations page for a freight-quoting tool keeps its own spreadsheet of every agent run it has started, and the spreadsheet keeps drifting out of date. Its developer wants an overview of runs, plus a closer view when someone clicks on one.

Claude Managed Agents (beta) calls each run a session and exposes both views over raw HTTP. `GET /v1/sessions` lists sessions, and adding a session ID to the path returns the details of that one session. Both cURL requests send the common Managed Agents headers, including the `managed-agents-2026-04-01` beta header.

```bash
HEADERS=(
  -H "Content-Type: application/json"
  -H "x-api-key: $ANTHROPIC_API_KEY"
  -H "anthropic-version: 2026-10-21"
  -H "anthropic-beta: managed-agents-2026-04-01"
)

# Overview
curl https://api.anthropic.com/v1/sessions "${HEADERS[@]}"

# One session
curl https://api.anthropic.com/v1/sessions/$SESSION_ID "${HEADERS[@]}"
```